**Can the account that bills customers also fetch their usage?**

It shouldn't. In Linked billing (Claude Platform OAuth, in beta), an app bills customers' requests as its operator service account, whose federation rule grants `workspace:developer` by default. That isn't the `org:admin` scope, and adding `org:admin` to the account is ruled out because the scope extends over the whole Admin API. Usage reads belong to a separate Admin API credential: authenticate to the Usage and Cost Analytics API with an Admin API key, for example, or with an OAuth access token that carries `org:admin`.